**What is Lovable? I saw it while browsing the Claude Marketplace.**

Lovable is listed in the Claude Marketplace under the category of app building platform, and it is marked as powered by Claude, Anthropic's AI model. Its listing sums the product up in one sentence: "Lovable empowers anyone to build, manage, and run apps or websites." Two things stand out in that description. The stated audience is anyone, and the claimed scope goes past the initial build to include managing and running the app or website afterward. That summary is the listing's own description of the product.